**Meaning of "Invalid API key" and "Rate limited — reload in 60s" in a TRES balance check**

Seeing "Rate limited — reload in 60s" during a comparison of TRES Finance balances with DeBank points to a `429` error from DeBank. The text "Invalid API key" in the artifact points instead to a DeBank `401` error. Claude is instructed to show these two messages by the error-handling rules of tres-asset-balance-validation, a skill in the TRES Finance plugin for Claude Code.